**Questions and answers: ZoomSDKManager in the Zoom plugin's wrapper sample**

*What is ZoomSDKManager?* It is the example C++/CLI wrapper class in the "SDK Wrappers and GUI Integration" guide of the partner-built Zoom plugin, in Anthropic's knowledge-work-plugins repository. Declared as `public ref class ZoomSDKManager sealed` inside `ZoomVideoSDK::Wrapper`, it is a singleton built with `gcnew ZoomSDKManager` and reached through the static property `Instance`.

*Which calls does it offer?* `bool Initialize(String^ sdkDllPath)`, `bool JoinSession(String^ sessionName, String^ token, String^ userName)` and `void LeaveSession()`. In the guide's architecture the native Zoom SDK is loaded dynamically via `sdk_dll_path`.

*Where does it live?* In `ZoomSDKManager.h` and `ZoomSDKManager.cpp`, inside the `ZoomVideoSDK.Wrapper` project of `videosdk-windows-dotnet-quickstart`. That layout also contains the solution `ZoomVideoSDK.CSharp.sln`, the runtime configuration file `config.json`, a WinForms app (`ZoomVideoSDK.WinForms`: `MainForm.cs`, `ZoomSDKInterop.cs`) and a WPF app (`ZoomVideoSDK.WPF`: `MainWindow.xaml`, `MainWindow.xaml.cs`).

*What belongs in the C# side?* UI controls and business logic. The guide's architecture has this layer using the managed `ZOOM_SDK_DOTNET_WRAP` namespace.

*How does C# hear about session events?* Through a delegate and an event:

```cpp
public delegate void SessionStatusChangedHandler(String^ status, String^ message);
event SessionStatusChangedHandler^ SessionStatusChanged;
```

A bridge method, `OnSessionStatusChanged`, raises that event on behalf of native callbacks.

*Who calls the bridge?* An unmanaged singleton, `NativeEventHandler`, whose instance comes from the static `GetInst()`. Methods such as `onSessionJoin()` pass the news along by calling `ZoomSDKManager::Instance->OnSessionStatusChanged(...)`.